Turning a design into "production-ready code with pixel-perfect fidelity" is what one marketplace listing on claude.com says its plugin lets Claude Code users do. The same listing names three further abilities: reaching the context of a design, pulling out information about its components, and retrieving its design tokens. The plugin described in these terms is the Figma plugin for Claude Code.